**Which argument makes a session non-blocking?**

*I can create Claude Managed Agents sessions from Python already. What do I add so that the agent doesn't sit waiting on each tool call?*

Add `async_tools={"type": "enabled"}` to the create call. Async tools let the agent keep working and answer your messages while calls run.

```python
session = client.beta.sessions.create(
    agent=AGENT_ID,
    environment_id=ENVIRONMENT_ID,
    async_tools={"type": "enabled"},
)
```

`AGENT_ID` and `ENVIRONMENT_ID` are your own agent and environment IDs. The value is an object with a `type` key. It has to be passed here, at creation, because a session update can't enable it afterward. Use the latest Python SDK, since older versions lack the field, and a model that supports async tools.